Priya, a litigation paralegal, is asked which employees were told to preserve their documents for a lawsuit and when the reminder is next due.

The `_log.yaml` row written by the `/matter-intake` skill, in the litigation-legal plugin of Anthropic's claude-for-legal repository, keeps this in its `legal_hold` block. The block holds `issued`, `issued_date`, `scope`, `custodians` (a list of names), `last_refresh`, `next_refresh` and `released`. The skill's sample row shows the shape:

```yaml
  legal_hold:
    issued: true
    issued_date: 2026-02-15
    scope: "Sales org 2023–2026"
    custodians: ["Jane Smith", "R. Chen", "T. Patel"]
    last_refresh: 2026-02-15
    next_refresh: 2026-08-15
    released: null
```

Priya reads the names from `custodians` and the due date from `next_refresh`. During intake, the next refresh date defaults to six months from issuance and can be adjusted per matter.